Henrik's recipe server, built on the Model Context Protocol (MCP), receives a handshake on version `2025-11-25` in which the client says nothing about interactive screens. He is tempted to assume support, since most clients he has tested can show them.

Silence means no. Interactive screens come from an MCP extension, an optional protocol addition identified as `io.modelcontextprotocol/ui`. On `2025-11-25` and earlier, extensions are advertised in `capabilities.extensions` during `initialize`. If the other side's capabilities omit the `extensions` field, or include it but omit a given extension, that extension should be treated as unsupported. This client declaration leaves the field out:

```json
"capabilities": {
  "elicitation": {}
}
```

Henrik then follows graceful degradation: the supporting side falls back to core protocol behavior, or rejects the request with an appropriate error if the extension is mandatory. For his recipes, the fallback is meaningful text content.